Carlos is a careful rep who likes the idea of Claude logging his calls but does not want entries appearing on customer records that he hasn't seen.

The call-prep skill in the Common Room plugin writes nothing to Common Room after a call without the seller's approval. Claude first proposes its updates grouped by record, such as attendee activities, an account note and role tags. It takes one approval per group, so Carlos can accept one group and hold back another. Claude writes what he approved, then reports what was written and anything that was rejected, with the reason.

Once that is done, Claude offers a next step: a follow-up email through the plugin's compose-outreach skill, or adding the attendees to a segment.